**Q: There's a little colored dot at the bottom of my Claude Code prompt, and today it turned purple. What am I looking at?**

That dot is the PR review status indicator, which Claude Code 2.1.20 added to the prompt footer. It shows the state of the pull request for your current branch as a colored dot with a clickable link. The states introduced in 2.1.20 were approved, changes requested, pending and draft.

Purple came a little later. Claude Code 2.1.23 changed merged pull requests to show a purple status indicator in the prompt footer, so a purple dot means the pull request has been merged.